**Can I point `ant` at a different host for a command?**

Yes. The Anthropic CLI (`ant`) has a global `--base-url` flag that overrides the API host. Add it to the command along with the URL you want:

```sh
ant models list --base-url https://api.anthropic.com --format json
```

The environment variable `ANTHROPIC_BASE_URL` is the other way to override the host. A version detail applies to the variable: from `ant` 2.17.0, passing `--profile <name>` to select a saved credentials profile makes a request ignore `ANTHROPIC_BASE_URL`. The flag is also useful with `ant auth login`, where `--base-url https://api.anthropic.com` keeps the login off a proxy or gateway named in `ANTHROPIC_BASE_URL`.